**Can browser calls from one turn be run concurrently?**

They can't. Pressing Enter submits a search only if the text was typed first, and the text lands in the right place only if the field was clicked before that. Later calls in a turn usually build on earlier ones, so reordering or overlapping them breaks what Claude planned. For this reason, an application using the Claude API's browser use tool (`browser_toolset_20260801`) executes a turn's `tool_use` blocks sequentially, first to last, exactly as they appear in `response.content`.